An administrator at an insurance brokerage has a list of similar-looking folders from an underwriter's Windows PC, each with a size and a last-write date. The underwriter says that his assistant history vanished on a Tuesday. Which folder has it?

When restoring Claude for M365 data, she compares the `.indexeddb.leveldb` folders and any folders named exactly `https_pivot.claude.ai_0`, all under `%LOCALAPPDATA%\Microsoft\Office\16.0\Wef\webview2`. The `.blob` folders, and `.bak` names left by an earlier swap, also appear in the listing. The earlier store is the compared folder that was last written just before the history stopped appearing.

Its name decides whether she continues. A `.indexeddb.leveldb` folder is the older format, which the restore steps can swap in. A folder named exactly `https_pivot.claude.ai_0` is the newer format. The steps can't restore it, so in that case she stops.